For a Google Cloud project that wants to avoid being confined to base64 images, or that wants image input in both Claude Managed Agents and the Messages API, the matching choice is Claude Models on Google Cloud (Anthropic managed). Its counterpart, Claude Models on Google Cloud (Google managed), requires each image to be base64-encoded in the request.